**Checking eligibility before relying on Bedrock for restricted access**

Before an admin commits to Amazon Bedrock for a team that depends on verified cyber access to Claude, one check belongs early in the plan: whether the organization is eligible for that access on Bedrock. Availability there is limited, so it shouldn't be assumed when planning a move from Claude Enterprise to Claude Desktop on a cloud provider. The program with this Bedrock limit is the Cyber Verification Program (CVP), and its Help Center article says who qualifies.